A game studio points its new player-support workspace at the S3 bucket that its moderation workspace already writes to. Fresh files keep arriving, and the engineer assumes the new workspace is connected. The files don't establish that.

With Enterprise Frontier Safeguards (EFS), a beta feature on Claude Platform on AWS, the usual check is to send test requests and watch for new objects under `slab/` or `safeguards-data/slab/` in the bucket chosen under **Sealed Safety Data storage**, where encrypted prompts, responses, and model reasoning go. When another workspace already sends data to that bucket, new objects don't show that the new workspace's bucket selection took effect.

The studio should ask its Anthropic account team before sending real traffic to the player-support workspace. In the meantime, only test requests with no sensitive data should go there.